**Sign in with Claude Console** is how users of Claude Desktop on third-party (3P) sign in to the Claude API when no static key or credential helper is configured. It opens the Claude Console sign-in and approval pages in the user's default browser. The firewall must allow `platform.claude.com`, `hcaptcha.com`, `*.hcaptcha.com`, and `challenges.cloudflare.com`. Users who sign in to Claude Console with single sign-on also need `api.workos.com`, `auth.workos.com`, and `sso.claude.com`.